A Client ID Metadata Document (CIMD) is one of the OAuth 2.0 client registration methods that Claude supports for remote MCP servers, under the type name `oauth_cimd`. Claude normally uses CIMD only on a condition: the authorization server's metadata must advertise both of the required CIMD values. When that condition isn't met, Claude falls back to Dynamic Client Registration (DCR, RFC 7591), the method behind the `oauth_dcr` type.